**Finding help for books that won't agree**

A controller at a mid-sized investment firm spends the first days of each month chasing differences between the firm's main books and the detailed records that feed them. She uses Claude and wonders whether a ready-made add-on covers this work.

GL Reconciler is a plugin in the Claude marketplace for general ledger reconciliation, which is the comparison of the general ledger (the main books) with a subledger (the detailed records). Its listing sums it up in one line: "Finds breaks, traces root cause, routes for sign-off." A break is a mismatch found during that comparison, so the line covers locating her differences, explaining them, and sending the result for approval.

The listing is at claude.com/marketplace/plugins/gl-reconciler, and it carries an "Add to Claude" link that opens in a new tab.